An operations developer, Sana, wants to check whether her colleagues have followed up on the company's pending appeal in the Claude directory. Until now she has asked around in chat.

She can look for `claude_directory_case_replied` activities in the Compliance API feed, GET `/v1/compliance/activities`. This activity records that a member of the organization replied to one of the organization's open cases in the Claude directory. Its `case_id` names the case that was replied to, for example "dcas_01HX...", so she can match it to the `claude_directory_case_created` activity recorded when the case was opened. Its `case_type`, which says what the case asks for, is `appeal`, `unspecified`, `upload_hosts_request` or `verified_request`. If Sana's code maps case types for both activities, one difference matters: `claude_directory_case_created` also lists `oauth_app_review`, and `claude_directory_case_replied` does not.